**Q: I assume people mostly use Smartsheet's Claude connector as a lookup tool, and hardly anyone changes anything through it. Is that right?**

No, nearly half of the usage involved action. The Smartsheet MCP Connector for Claude lets users work with Smartsheet from a Claude conversation, and Smartsheet reported that 48% of all connector usage went beyond querying data. Users were creating sheets, updating rows and flagging risks through Claude. "That's not chat," said Drew Garner, Smartsheet's SVP of AI & Data Platform. "That's execution."

People also found these abilities without help. According to the Smartsheet case study, users discovered 27 distinct capabilities with zero documentation or training, through natural conversation alone.